**Briefing: The Ten Event Categories in the Zoom Plugin's Quick Reference for the Video SDK for Web**

The Zoom plugin for Claude closes its events reference for the Zoom Video SDK for Web with a quick reference table, which sorts event names into ten categories.

Session has one entry, `connection-change`. Participants has three: `user-added`, `user-removed` and `user-updated`.

Three media categories list four events apiece. Video consists of `peer-video-state-change`, `video-capturing-change`, `video-dimension-change` and `video-active-change`. Audio consists of `current-audio-change`, `host-ask-unmute-audio`, `active-speaker` and `auto-play-audio-failed`. Share consists of `active-share-change`, `passively-stop-share`, `share-privilege-change` and `share-content-change`.

For Chat, the table names `chat-on-message`, `chat-privilege-change` and the pattern `chat-file-*-progress`, where the asterisk is a wildcard standing for more than one event name. Recording is covered by `recording-change` and `individual-recording-change`. Under Transcription, the entries are `caption-message`, `caption-status` and `caption-enable`.

The last two rows concern hardware and connection quality. Device lists `device-change` and `device-permission-change`, and Network lists `network-quality-change` together with a second wildcard pattern, `*-statistic-data-change`.

The table is a selection and does not hold every event that the full reference describes. It has no rows for the command channel, live stream, far end camera control, subsession or whiteboard events, which are documented in their own parts of the reference. An application registers any individual event by passing its full name in the same call:

```javascript
client.on('event-name', (payload) => { /* handle */ });
```